**Code review: kicking off a report session (Claude Managed Agents, Python SDK)**

The change under review starts a Managed Agents session (beta) whose only job is to build a spreadsheet model.

```python
client.beta.sessions.events.send(
    session_id=session.id,
    events=[
        {
            "type": "user.define_outcome",
            "description": "Build a DCF model for Costco in .xlsx",
            "rubric": {"type": "text", "content": RUBRIC_MD},
            "max_iterations": 25,
        }
    ],
)
```

The author's notes add that a `user.message` repeating the task is sent right afterward "to start the agent".

**Approved: the event type.** The session exists to produce a single deliverable, which is the case for `user.define_outcome`. An outcome pairs a task with a rubric and has the work graded and revised. Reports, PRs and datasets would be treated the same way.

**Must fix: `max_iterations`.** The ceiling is 20, so 25 is out of range. Pick an integer up to 20, or delete the line and accept the default of 3.

**Must fix: the follow-up message.** The agent begins as soon as the outcome event arrives, and `description` already carries the task. Remove the `user.message`. The sole exception is an outcome worded generally, like "fixes the reported bug", which depends on the bug report itself. In that case the message goes first and the outcome second, together in one `initial_events` array on the session. This description is specific, so the exception does not apply.

**Suggestion: the rubric.** If other sessions will use the same Markdown criteria, upload them once with `client.files.upload(...)` and switch to:

```python
"rubric": {"type": "file", "file_id": rubric.id}
```

Either shape satisfies the required `rubric` field, provided the criteria are explicit and independently gradeable.